# Troubleshooting AWS sign-in for Code sessions over SSH (Claude Desktop on 3P)

Use these checks when Claude Desktop on 3P is configured with AWS credentials and a Code session over SSH does not sign in as expected.

**The app uses AWS SSO, but the host has no matching profile.** With `inferenceBedrockSsoRoleName` in use, a session on a Linux or macOS host relies on one of the host's own AWS profiles, set to the same account and role. Each user has to create it there by running `aws configure sso --use-device-code`. The host needs no browser for this.

**The AWS folder is outside the home folder.** `inferenceBedrockAwsDir` names the folder with the AWS config and credentials files, and SSH sessions look for the same folder under the user's home folder on the host. When the configured folder does not sit inside the home folder on the local computer, those sessions need a launcher.

**No profile is named and the files are in `~/.aws`.** If `inferenceBedrockProfile` is unset, the session uses the `default` profile, but it never takes that profile from `~/.aws`. A launcher is required in that case as well.

**A profile is named, but the launcher wins.** Check `claudeCodeProcessWrapperEnabled`. While it is on, a host's launcher leads over the profile named in `inferenceBedrockProfile`.

**The files are links or share a folder.** Keep the AWS files as regular files rather than links, in a folder of their own. If the configuration uses a `credential_process` program, store that program in a location where the user cannot write.